**Q: Is a Claude org findable by coworkers out of the box, or do I have to opt in?**

That depends on the plan and on whether the organization is new. The setting is discoverability, part of organization discovery, which lets people who sign up with a matching work email find and join your organization.

- **New Team plan organizations:** on by default. Admins see the option pre-selected during plan onboarding.
- **New Enterprise plan organizations:** off by default. Admins see the option disabled on the Organization and access page.
- **Existing organizations:** off by default. Admins can turn it on from settings at any time.

Organization discovery is unavailable if your organization has single sign-on (SSO) enabled.